A property management firm wants two screens: one where each leasing agent sees only the messages callers left for them, and one where the regional director sees messages across the company. Which requests feed each screen?

The Zoom Phone API has a separate voicemail listing for each case. The agent's screen uses the per-user operation, `phoneUserVoiceMails`, which gets one user's voicemails and names that user in the path through `{userId}`. The director's screen uses `accountVoiceMails`, which gets the account's voicemails and has no user in its path.

```
GET /phone/users/{userId}/voice_mails
GET /phone/voice_mails
```

Both paths sit under the base URL `https://api.zoom.us/v2`. They appear under the Voicemails tag of the Zoom Phone endpoint inventory in the Zoom plugin's rest-api skill, part of the anthropics/knowledge-work-plugins repository.